# Choosing a first Claude Approvals policy

Claude Approvals is a GitHub check driven by a policy file, `.claude/approvals.yml`, which sets who has to approve a pull request. To pick between the two starter policies, decide whether Claude is allowed to approve.

**If Claude may approve, copy "Let Claude approve when Code Review passes".** After the policy is enforced, meaning the check can block a merge, a pull request that passes Claude's review usually needs nobody but its author. Changes under `.claude/` are the exception. Pull requests that do not pass usually need one person besides the author. Consider the cost first: this policy can start a billed Code Review at each push, and observe mode, the trial mode it ships in, is billed as well. Code Review settings that ask for fewer reviews do not cap this, because the policy adds to them.

**If Claude should only comment, copy "Keep two people on each change".** A pull request then usually needs one person in addition to the author.

**If only one person has write access, do not enforce either policy yet.** Both starter policies require two people on a change under `.claude/`, and the policy file lives in that folder. The repository needs two people with write access before enforcement.

**If you would rather not write the YAML by hand,** type `/claude-approvals` at the Claude Code prompt in the repository, followed by a description of what you want:

```text
/claude-approvals keep two people on each change and have Claude only comment
```

Claude then writes the policy file or changes an existing one. The command needs Claude Code v2.1.331 or later and feature-flag fetching.